An application that wants to learn when a cron-triggered agent run fails, or when its deployment gets paused, does not need to poll the Claude Managed Agents beta API. Webhooks deliver both kinds of news. Whether a scheduled run started, succeeded or failed arrives as a `deployment_run.*` event, with one gap: runs started manually send none. Creation, update, pause, unpause, archival and deletion of the scheduled deployment itself arrive as `deployment.*` events.